**What do Managed Agents permission policies actually cover?**

*Reading through Claude Managed Agents for the first time. Is "permission policy" only about the built-in tools, or does it reach further?*

It reaches all three kinds of tools an agent can have. In Claude Managed Agents (beta), permission policies decide which tool calls can run for the agent toolset, for MCP toolsets (tools that come from an MCP server), and for custom tools.

Custom tools need one extra step from you. Your own application executes them, so your code should check the outcome of each custom tool call first and only then decide whether to run it.